**Picking up the latest Claude Code conversation in a directory**

Returning to the last conversation held in the current directory takes one Claude Code CLI flag: `--continue`, or `-c`. A background session that has finished counts as a candidate, and so does a session that brought in the directory through `/add-dir`. If the expected conversation doesn't load, it may have come from `claude -p` or the Agent SDK, or begun with `/loop` as its first prompt, since those are passed over. Running `claude -p --continue "query"` takes them into account.